**Projects from an incidents folder**

A project created from an incidents folder in Claude Cowork keeps three reference items attached: the postmortem template, the severity definitions, and the blameless-language guide. Having the template available as context shapes what Claude writes. The output drops straight into the team's own sections, uses its severity scale, and follows its action-item format.